If a long job on an MCP (Model Context Protocol) server asked for input and your `Elicitation` hook or `onElicitation` callback never fired, look at the kind of session that you used. In an Agent SDK session or a `claude -p` run, Claude Code skips both handlers for a question that comes from an MCP task. What it does in their place is send the server a request to cancel that task, so neither mechanism can supply the answer in those sessions.